# Frequently asked questions: speed and reply length on Claude Fable 5.2

**Why does a simple "hello" take a while to come back?**
Claude Fable 5.2 thinks before nearly every reply when effort is `high` or above, and greetings are no exception. Effort is the Claude API setting that governs how much the model thinks, how many tool calls it makes, how long a turn runs, and how many tokens it spends. Its levels are `low`, `medium`, `high`, `xhigh`, and `max`. When basic requests feel slow or cost more than expected, run those turns at a lower level.

**Can the system prompt tell the model to skip the thinking?**
That didn't work in Anthropic's testing. With effort at `medium` or higher, Claude Fable 5.2 kept thinking despite an instruction to answer directly without deliberating.

**Will lower effort shorten the answers?**
Barely. The length of an assistant turn's response changes little with effort on Claude Fable 5.2. Ask for the length and tone you want in the prompt, and tune effort alongside that prompt.

**How do I lower effort for a few turns without losing the prompt cache?**
Use per-message effort, a beta feature that needs the `mid-conversation-output-config-2026-07-01` header. It switches levels inside a conversation and keeps the cache. The new level stays in force until another change replaces it, so raise it again when harder work begins.

**What if per-message effort isn't offered on my platform?**
Send a different top-level `effort` value on the next request. This can invalidate the cached messages.